**Secret replacement and ping checks for the Managed Agents 0.20.0 upgrade**

Secret replacement and ping blocking are two security checks in the upgrade of self-hosted Claude Managed Agents to 0.20.0. The first exists because earlier releases could expose secrets, so check which ones to replace. The second applies on Kubernetes: some network plugins let pings bypass network policies, which means sandboxes might be able to send data out in pings. Check that pings are blocked in your cluster.